A smart-home vendor's hub must run its automations on a non-Claude model that the hardware partner supplies. The developer would like a strong Claude model to supervise, checking in after every step.

A leaner shape is the documented one. When the executor, the model doing the work, is constrained to be cheap or non-Claude, a single planning call by the strong model at the start can pay for itself, with zero interaction between the models mid-run. Claude writes the plan once, and the hub's model carries it out alone. Step-by-step check-ins fall outside this exception.

The case earns a task-shape preflight in an eval-driven cost-reduction search; it is no guarantee of savings. Multi-model topologies remain the last step of that search, so the developer should measure the plan-once design on the vendor's own eval before adopting it.